**Null keys in `multiagent_20261001` (Claude Managed Agents)**

`null` as the value of a key in a `multiagent_20261001` configuration means that the key takes its default. This holds both when an agent is created and when it is updated in Claude Managed Agents, whose Create Agent endpoint (`POST /v1/agents`) is in beta and needs the header value `managed-agents-2026-04-01`. Because `workflows` defaults to enabled, `"workflows": null` enables workflows and does not disable them. The request below leaves the agent able to start workflow runs.

```json
{"multiagent": {"type": "multiagent_20261001", "workflows": null}}
```